**Q: Our team runs Claude Code through an LLM gateway, and the `Waiting for API response` banner keeps popping up and vanishing while Claude is thinking. How do we stop that?**

Update Claude Code to v2.1.309 or later. From that version, the banner appears only after 45 seconds without data on gateway-style connections, where earlier versions showed it after 20 seconds. The longer threshold covers three setups:

- `ANTHROPIC_BASE_URL` set to a host other than the Anthropic API, such as your LLM gateway
- A Claude apps gateway session
- Claude Platform on AWS with `ANTHROPIC_AWS_BASE_URL` set

The banner itself doesn't mean the request failed, and it clears once data resumes. If it returns on every attempt, treat that as a network issue.